**Q: Our lab manager warned me that everything in the Strand AI connector for Claude burns credits, even checking a price or segmenting cells. True?**

No, several operations in the Strand AI connector for Claude cost nothing. Reads, marker discovery (seeing which protein markers are available), segmentation and dry-run estimates are all credit-free. A dry-run estimate shows the credits a job would need before you submit it, so checking the cost does not spend anything. Credits come into play with a real job submission, which reserves the displayed estimate. In practice you can browse samples, look through markers, request cell segmentation and get an estimate without using credits, and the reservation happens when you actually submit.